Clicking through one workspace's settings, an engineer at a pet-food manufacturer can't find where to tell Anthropic about the bucket made for an internal recipe-costing tool.

For Enterprise Frontier Safeguards (EFS, in beta) on Claude Platform on AWS, buckets and keys are added for the organization as a whole. Open the Data retention page in the Claude Console at `platform.claude.com/data-controls/retention`, and choose **Organization** at the top of the page.

From that view, the bucket goes in through the **Connect storage** dialog. It isn't available right away: workspaces can use it once **Test setup** passes. If the manufacturer also wants its own encryption key, which is optional, the engineer registers it under **Encryption keys**. Turning EFS on comes afterward, by switching from **Organization** to the workspace and selecting the bucket there.